**Loop over levels outside, requests inside**

For prompt cache reads to be comparable between settings, a test script should not send request A at `low`, then A at `high`, then B at `low`. It should send A, B and C at `low`, finish them, and then send A, B and C in that same order at `high`. This level-by-level pattern is the recommended run order for a Claude API effort sweep over `output_config.effort`.